**Is it only the Bedrock client that lost its version constant in Ruby?**

*I hit a reference to `Anthropic::BedrockClient::DEFAULT_VERSION` that no longer resolves after our upgrade. Another service of ours runs on Vertex, and I figured that one is fine.*

The Vertex service needs the same check. The Claude API Ruby SDK release for API version `2026-10-21` removes the constant from both platform clients: `Anthropic::BedrockClient::DEFAULT_VERSION` and `Anthropic::VertexClient::DEFAULT_VERSION`. Search both codebases for `DEFAULT_VERSION` and take out any reference to either constant as part of the upgrade.

Teams that also write Go will meet a matching removal, since the Go SDK release for the same API version drops `vertex.DefaultVersion` and `bedrock.DefaultVersion`.